**What the prefix check skips on the Claude API**

The prefix check, part of preserved thinking, tests whether `system`, `tools`, or earlier messages changed ahead of a thinking block. On the Claude API it passes over models that lack preserved thinking, along with the blocks those models write. That makes certain temporary changes safe in requests to such models: leaving out `role: "system"` messages, and adjusting the top-level system prompt and tools. Restore the originals when going back to a model that accepts system messages.